The IPGeolocation.io MCP Server, a plugin in the Claude marketplace, provides 16 tools. According to its listing, they cover seven areas: IP geolocation, IP security, abuse contact lookup, ASN data, timezone lookups and conversions, astronomy data, and user-agent parsing. The server is the official one from ipgeolocation.io.